The employer of record for the early-career, AI-trained fellows whom Anthropic's fellowship program places in nonprofits is CodePath. An employer of record is the organization that formally employs a worker. CodePath holds this role as Anthropic's partner in Claude Corps, the program that Anthropic funds and manages.